A team running Claude Mythos 5.1, Claude Mythos 5.2 or Claude Fable 5.2 on Amazon Bedrock should not count on compaction that leaves thinking valid in the kept turns. The docs do not list those models there, and an unlisted model should be handled as unsupported. A platform's support therefore does not extend to all of its models. This per-platform model rule governs the append-only form of on-demand compaction, beta `compact-2026-09-04`.